The `ai-crawler-check` skill, part of Atlan's AEO Skills plugin in the Claude marketplace, looks at a site's robots.txt to see which AI crawlers it allows. GPTBot, ClaudeBot and PerplexityBot are examples of the crawlers it checks. Along with that result, the skill gives the lines to change. It is meant for users who ask if AI can see or crawl their pages.